**Q: I'm new to this. When my app sends someone to Zoom to approve access, what does that link need to contain if I'm using state and PKCE together?**

The state + PKCE example in the Zoom plugin's OAuth skill, found in Anthropic's knowledge-work-plugins repository, redirects to `https://zoom.us/oauth/authorize` with six query parameters:

```javascript
const authURL = new URL('https://zoom.us/oauth/authorize');
authURL.searchParams.set('response_type', 'code');
authURL.searchParams.set('client_id', CLIENT_ID);
authURL.searchParams.set('redirect_uri', REDIRECT_URI);
authURL.searchParams.set('state', state); // CSRF protection
authURL.searchParams.set('code_challenge', code_challenge); // PKCE
authURL.searchParams.set('code_challenge_method', 'S256');

res.redirect(authURL.toString());
```

Here `response_type` is set to `code`, while `client_id` and `redirect_uri` carry your app's values. The `state` parameter is the random value that defends against Cross-Site Request Forgery (CSRF). The last two belong to PKCE, the protection against authorization code interception: `code_challenge` holds the generated challenge, and `code_challenge_method` is `S256`.